**What does DataHub say its Claude plugin is for, in a sentence?**

DataHub's listing in the Claude marketplace sums it up as "the context layer that makes AI agents enterprise-ready." The fuller claim, also DataHub's own, is that its MCP server supplies AI agents with the enterprise context they need in order to work with an organization's data. In practice the listing spells that context out as things like business definitions, ownership, governance policies, quality signals, documentation, lineage and real SQL queries, all reachable through the MCP server's tools.